**I assumed `/contact_center/recordings` was the only way to reach recordings in the Zoom Contact Center API. Is it?**

No. Recordings can also be reached per engagement and per queue, and each of those paths supports both listing and deleting. At `/contact_center/engagements/{engagementId}/recordings`, GET lists an engagement's recordings (`listEngagementRecordings`) and DELETE deletes them (`deleteEngagementRecordings`). At `/contact_center/queues/{queueId}/recordings`, GET lists a queue's recordings (`listQueueRecordings`) and DELETE deletes them (`deleteQueueRecordings`).

In the Contact Center reference of the partner-built Zoom plugin for Claude, the two engagement operations are filed under the Recordings tag, while the two queue operations are filed under the Queues tag.